**Are there sample philosophies in the canvas-design skill, and can Claude treat their length as the model?**

There are five samples, but their length is not the target. The canvas-design skill in Anthropic's anthropics/skills repository lists "Concrete Poetry", "Chromatic Language", "Analog Meditation", "Organic Systems" and "Geometric Silence" as example design philosophies, meaning aesthetic movements that are later expressed as visual art. Each has a one-line philosophy and a short visual expression passage. The skill adds a note: "These are condensed examples. The actual design philosophy should be 4-6 substantial paragraphs."